**Q: Two of my Claude apps gateway policies both have an `env` block, and a few variable names overlap. With layering on, which value does a developer who matches both end up with?**

Under `policy_mode: layered` (Claude Code v2.1.316 or later on every gateway replica), `env` entries merge one name at a time. A variable that only one matching policy sets is kept. When several matching policies set the same name, the value comes from the one listed first in `policies`. For example, if both set `ANTHROPIC_DEFAULT_OPUS_MODEL`, the higher policy's value is used. `modelOverrides` and `skillOverrides` merge by name in the same way. Keys in a policy's `desktop` block are handled differently: apart from `managedMcpServers`, they merge by the rules that govern the base `desktop` block.